A new analyst starts Monday, and his manager, Luis, wants the team's reporting plugin waiting for him in Claude. The analyst has a company email address but hasn't been added to the company's Claude organization yet, so his name isn't among the members.

On a Claude Team or Enterprise plan, Luis can still type the email address into the plugin's **Share** dialog. Because **Share** reaches only members of the organization, someone who isn't a member yet is first invited to join it. This holds where the organization lets members send invitations.

That behavior matters in the opposite case too. If Luis enters an outside contractor's address, the contractor may receive an invitation to join the company's organization. For someone in another organization or on a personal plan, Luis sends the `.plugin` file or a zip of the plugin instead.